**How to require customers' own tokens in the Claude Console**

Making a customer's own OAuth access token the only way to bill them takes one reversible change in the Claude Console: switch it back off and Linked billing's default, operator-only authentication, returns. In the Claude Platform OAuth beta, go to your app's **Client authentication** tab and look under the operator service account. Enable **Disable operator-only tokenless authentication** there and accept the confirmation dialog. The API calls this setting `disable_operator_only_auth`.